Webhook retries arriving out of order, authentication headers expiring mid-request and rate limits differing from one endpoint to another are undocumented behaviors that, by Anthropic's account, show up in production. A team that built on an optimistic reading of the vendor's documentation discovers them when users are already experiencing failures. That documentation-led approach holds up for simple integrations with forgiving APIs, Anthropic says in its October 27, 2025 article "How to integrate APIs seamlessly."